**MCP connector and data retention**

The MCP connector, Claude's beta feature for connecting to remote Model Context Protocol (MCP) servers directly from the Messages API, is not covered by zero data retention (ZDR) arrangements. Data exchanged with MCP servers is retained according to Anthropic's standard data retention policy. That data includes the tool definitions that describe a server's tools and the execution results that come back when the tools run.